A music-licensing service already has an internal endpoint that returns a signed statement of who is calling, and its model proxy accepts that statement directly. The developer of the royalty-lookup agent wonders whether an OAuth server must be added before the agent can use it.

It doesn't have to be. On a self-hosted Claude Managed Agents server with `inference.provider: gateway`, setting `inference.credentials.supplier: oauth_exchange` activates the short-lived gateway token settings, which apply with no other supplier. They require `inference.credentials.assertion.url`, the URL of an HTTP callback that returns a signed assertion. The `inference.credentials.exchange.*` settings, which trade the assertion for a token, are optional as a group. Without them, the server sends the gateway what the callback returns.

```yaml
inference:
  credentials:
    supplier: oauth_exchange
    assertion:
      url: "https://signer.music.example/assertion"
      auth:
        type: bearer_file
        token_file: /run/secrets/signer-token
```

The `auth.type` setting, which says how the server authenticates to the callback, is required too.